Priyanka, an Owner of her biotech company's Claude Enterprise organization, keeps hearing that "some team" runs out of Claude budget every month. She won't raise anyone's cap until she knows which team it is and whether the work justifies it.

Three data sources, used in order, give her the answer:

1. **Usage page** (in Organization settings): find which group spends the most time at its spend limit.
2. **Smart report**, scoped to that group: see what the group is working on and the spend attached to it. Smart reports are written by Claude from a sample of sessions, are off by default, and shouldn't be used for evaluating individual performance or making employment decisions.
3. **Survey**, sent to that group: ask what the work is worth to them. Members answer inside Claude.

She ends up with one group's time at limit, the work behind it, and the group's own view, side by side.